**Q: My understanding is that the `@anthropic-ai/sdk` client won't let me pass an API key and an auth token together. Correct?**

Yes. According to the CLAUDE.md file in the anthropics/anthropic-sdk-typescript repository, the client rejects more than one of these five options with a `TypeError`: `apiKey`, `authToken`, `credentials`, `config`, and `profile`. The rule covers any combination from that list, so `apiKey` with `profile` is rejected just as `apiKey` with `authToken` is. Supply a single one, as the README's getting-started example does:

```js
const client = new Anthropic({
  apiKey: process.env['ANTHROPIC_API_KEY'], // This is the default and can be omitted
});
```